**"Check the console," said the message**

A contractor joining a hotel-booking project gets a note from the lead: "The room-upgrade agent is in the console, have a look." She opens platform.claude.com, which is the only console she knows, and then learns that the lead meant something else.

The project runs self-hosted Claude Managed Agents, and a self-hosted server has a console of its own. That console is a webpage served by the server at the same address as its API, for example `https://cma.example.com/`. It isn't the Claude Console at platform.claude.com.

The scope is narrow as well: the console on a self-hosted server shows only what is on that server. Within that, her role decides what appears, so unless she is an administrator, she sees only agents created under her own sign-in.